# Code review: a Skill upload script for Microsoft Foundry

The script under review calls the beta Create Skill endpoint on Microsoft Foundry and saves a handle for the new Skill.

```bash
curl https://$ANTHROPIC_FOUNDRY_RESOURCE.services.ai.azure.com/anthropic/v1/skills \
    -H 'Content-Type: application/json' \
    -H 'anthropic-version: 2026-10-21' \
    -H "Authorization: Bearer $ANTHROPIC_FOUNDRY_API_KEY" \
    -F 'files[]=@/path/to/file' > skill.json

KEY=$(jq -r '.display_name' skill.json)
jq -r '.id' skill.json | grep -Eq '^skill_[A-Za-z0-9]{26}$' || exit 1
```

**Comment 1: the content type is wrong.** Create Skill takes a form-data body, with the uploads in the `files[]` array. The header should read `multipart/form-data`.

**Comment 2: the authentication header is wrong.** On Microsoft Foundry the key goes in an `api-key` header, not in `Authorization: Bearer`. The URL and the `anthropic-version` value are correct as written.

**Comment 3: `display_name` is a poor key.** It is a single-line label for people to read, limited to 255 characters, and it is not unique. Two Skills can carry the same label. When the request omits it, as this one does, the value is derived from `name` in the SKILL.md frontmatter. Use `id`, the Skill's unique identifier.

**Comment 4: remove the pattern check.** An ID such as `skill_01JAbcdefghijklmnopqrstuvw` passes today, but the format and length of IDs may change over time, and a valid ID could then fail the test.

The revised script:

```bash
curl https://$ANTHROPIC_FOUNDRY_RESOURCE.services.ai.azure.com/anthropic/v1/skills \
    -H 'Content-Type: multipart/form-data' \
    -H 'anthropic-version: 2026-10-21' \
    -H "api-key: $ANTHROPIC_FOUNDRY_API_KEY" \
    -F 'files[]=@/path/to/file' > skill.json

KEY=$(jq -r '.id' skill.json)
```